An engineering manager who rolls out Claude Code and wants to follow its uptake and developer productivity would turn to the Claude Code Analytics API on Claude Platform. An administrator with a different goal, having a registered endpoint receive an event about enforcement actions on the organization's user profiles, would set that up with organization webhooks.